Imagine that Claude changes a file with one of its file editing tools, and later in the same Claude Code conversation a Bash command modifies that file again. Restoring code to an earlier point reverts the shell command's change too. What decides this is the earlier edit: it must come from Claude's file editing tools and happen in your conversation, otherwise the file is untracked and remains unchanged. The command that performs this undo is `/rewind`, also available as `/undo`.